**Q: OK, so Claude Code says `/plugin isn't available in this environment`. How do I actually get the plugin installed, then?**

Install it from whichever Claude Code surface you're working on. If that's the VS Code extension, follow the extension's own plugin install steps.

With a terminal available, you have two routes. The first is to run `claude` and type `/plugin` at the Claude Code prompt. The second needs no session at all and runs straight from your shell:

```shell
claude plugin install <plugin>@<marketplace>
```

Replace `<plugin>` with the plugin's name and `<marketplace>` with the catalog it comes from. The message itself appears where `/plugin` can't run, such as non-interactive mode with `claude -p` or the Agent SDK.